**I've written plenty of tool loops. Beyond running the tool and sending back the result, is there anything the Claude Cookbook zoom loop does that I shouldn't drop?**

Keep the stop-reason handling, meaning the logic that checks why each of Claude's responses ended. In the Python notebook "Giving Claude a zoom tool for reading fine image detail", which runs on `claude-fable-5`, the agentic loop repeats an exchange: Claude calls `zoom(x1, y1, x2, y2)`, your `handle_zoom()` returns a magnified crop from the full-resolution original, and this continues until Claude answers. Turns in this loop can be long and heavy on thinking. The stop-reason handling is the part that keeps such turns from silently truncating, so carry it over when you lift the zoom tool into your own project.